**Getting tool content into Claude Code traces**

To see tool content in the `tool.output` span event, a Claude Code deployment needs OpenTelemetry tracing in place plus one opt-in, because this logging is off by default. Anything longer than the content limit (60 KB unless changed) is cut off. Span attributes that hold tool content aren't affected by this opt-in, since they have their own gates. The opt-in is `OTEL_LOG_TOOL_CONTENT`, set to `1`.

```bash
export OTEL_LOG_TOOL_CONTENT=1
claude
```